Will the pool be open this afternoon, and are there lanes left at 5? A recreation center's Claude-based assistant gets this question daily, and the answer depends on today's weather and on a reservations table that changes by the minute.

Neither piece of information is in Claude's training data. Anything outside that data or specific to a developer's own system, including current prices, today's weather and the contents of a database, has to be fetched through a tool. For lane availability, the developer writes a user-defined tool on the Claude API: Claude emits a `tool_use` block, the center's code queries the table, and the rows return in a `tool_result` block. Weather can come from another user-defined tool that makes an HTTP call, or from `web_search`, a server-executed tool that Anthropic runs once it is enabled in the request.